**`closeSession` and `destroy` in the Zoom UI Toolkit React example**

`closeSession(container)` and `destroy()` are the two Zoom Video SDK UI Toolkit calls that the Zoom plugin for Claude's React example makes, in that order, in the function returned from `useEffect`. The same cleanup sets a `mounted` flag to false, so that asynchronous initialization still in progress does not go on to join a session.

```typescript
return () => {
  mounted = false;
  if (uitoolkitRef.current && containerRef.current) {
    uitoolkitRef.current.closeSession(containerRef.current);
    uitoolkitRef.current.destroy();
  }
};
```